**`oversized_image` is set per image**

`oversized_image`, a key of the `transformations` field on a Claude Messages API image block, applies only to the block that carries it. The value `"downsize"` keeps automatic resizing and is the default when the field is omitted. The value `"error"` rejects the request if that image would be resized. Each block is checked against its own setting alone, so a single request may contain both kinds.